**Q: Our team is about to use the judge-setup prompt from Anthropic's Claude Code Migration Kit. It was proven in the kit's own runs, so we can trust what it produces, yes?**

It wasn't. The kit labels `prompts/00b-judge-setup.md` "Designed, not yet dogfooded" and points to its RUN-NOTES. Its advice is to treat the output "as a draft to debug, not a verdict to believe."

The prompt came out of a problem in the kit's earlier runs. Runs 1–3 built their judge, the harness that compares original and ported code, inside Step 6. That late-judge failure is what 00b exists to prevent: Run 1's referee shipped two comparator bugs before it could be trusted.